Extend, a document plugin in the Claude marketplace, does more than pull data out of files, by the account in its listing. It can identify document types. It can take a bundle and break it into separate documents. It can also fill PDF forms. The listing presents all three as tasks that a user carries out from chat.